A body of work can call for many Claude Code cloud sessions instead of just one. To have Claude handle the coordination of those sessions and report back, while you deal with only one conversation, use Projects in Claude Code. The sessions that Claude coordinates there are cloud sessions, as opposed to local sessions on your own machine.